When a regulation is new or has changed, a privacy team can compare it with its current privacy policy and practice by running `/privacy-legal:reg-gap-analysis`, which Claude for Legal names the Privacy Reg Gap Checker. To look for policy drift across saved Privacy Impact Assessments (PIAs), reviews of data processing agreements (DPAs) and triage results, the team runs `/privacy-legal:policy-monitor`, the Privacy Policy Monitor. Both come with Anthropic's `privacy-legal` plugin. What they flag supports the attorney's analysis and does not represent Anthropic's legal positions.